Two weeks of measured agreement between a model and a human reviewer decide whether automated alert triage moves on to a second rule. The trial runs on a single noisy rule already known for a high false positive rate. A frontier model is connected to its alerts, reads the underlying data through read-only access, and returns a structured disposition each time the rule fires. Expansion follows only when agreement proves tolerable. This rule-by-rule path is the advice of Anthropic's Zero Trust for AI agents guide, which cautions against automating the entire alert queue in one step.